**Bypassing other add-ons on one event**

Marcus maintains his company's Claude Code add-on. On one event he wants it to hand off without passing through the hooks of other installed add-ons, and so far he has been asking colleagues to uninstall theirs.

Claude Code mods (plugins with hooks) have `next.to` for this. It is part of a hook's `next` argument and skips other mods' hooks. It comes with a condition: to call `next.to`, the mod has to run in the `prepend` or `append` tier.

Marcus has two things to look up. First, the scope of the `prependPlugins` or `appendPlugins` setting tells him who can put his mod in one of those tiers. Second, he searches the mod type declarations for `type Next<` and reads the `to` entry under it, which lists the tiers that each of the two can skip to.